While tuning a shopping-comparison bot, Kwame decides to postpone loading a few rarely used browsing actions and load the everyday ones normally. He plans to mark only the rare ones as delayed.

That mixed plan does not fit the rules of the browser toolset in the Claude Messages API (`browser_toolset_20260801`). The toolset's `configs` object holds overrides keyed by member name, where a member is one part of the browser tool family, such as `type` or `navigate`. A member's `defer_loading` setting, an optional boolean or null, defers loading for that member, but it must resolve to the same value on every enabled member of the toolset.

Kwame therefore chooses one value for all enabled members: deferred for all, or for none. The rule covers enabled members, so actions he never needs can be switched off with `enabled: false`, which withholds them from the served schema.